The `async_tools` setting of a Claude Managed Agents session is off when omitted. Passing `{type: "enabled"}` lets the agent carry on working and read messages while its tool calls run. Two cautions apply. The field is create-only, so a session that already exists cannot have it turned on. It also changes how the client answers calls, so client code needs to account for that before enabling it.

```ts
const session = await client.beta.sessions.create({
  agent: agent.id,
  environment_id: environmentId,
  async_tools: { type: "enabled" },
});
```